# How to Carry State Through a Slash-Command Workflow

These steps follow advanced-workflows.md, a reference in the command-development skill of the plugin-dev plugin (anthropics/claude-plugins-official), and draw on its deployment examples for Claude Code slash commands.

1. **Choose a `.local.md` file.** The reference recommends these files for persistent state. Its deployment example uses `.claude/deployment-state.local.md`.

2. **Write the initial state.** The example's initialize command takes `argument-hint: [environment]` and `allowed-tools: Write, Bash(git:*)`. Its YAML sets `workflow: deployment`, `environment: $1` (the first positional argument) and `stage: initialized`. Three more fields come from Bash execution with the !` syntax:

```yaml
branch: !`git branch --show-current`
commit: !`git rev-parse HEAD`
timestamp: !`date -u +%Y-%m-%dT%H:%M:%SZ`
```

3. **Read and update it in later commands.** The @ file reference `@.claude/deployment-state.local.md` loads the state. The validation command (`allowed-tools: Read, Bash`) moves it to 'validated', and the execution command (`allowed-tools: Read, Bash, Write`) moves it to 'completed'. The best practices call for writing complete state files atomically and for checking the file's format and completeness.

4. **Log checkpoints when a command has several stages.** The separate "Checkpoint Recovery" pattern appends a line after each of its validation, build and deploy steps. After a failure, the user continues with `/deployment-resume [last-successful-checkpoint]`.

```markdown
!`deploy.sh`
echo "checkpoint:deploy" >> .claude/deployment-checkpoints.log
```

   Here `deploy.sh` is an example placeholder.

5. **Clean up.** Stale state files should be removed. The example's cleanup command (`allowed-tools: Bash`) finishes with `rm .claude/deployment-state.local.md`.

6. **Document the format.** The remaining state management practice is to document the state file formats.